Anthropic's `diligence-grid` managed-agent template treats the documents in a virtual data room (VDR) as untrusted input. That covers contracts, board minutes, side letters and counterparty uploads. Its README explains that a counterparty-uploaded contract can contain strings meant to manipulate either the reviewer or the downstream toolchain. The template responds with four-tier isolation, which the README says "keeps the Write hand and the MCP hand away from the documents."